"My lead agent told its helper that deleting the old build folders was fine. Doesn't that count as my approval?" asks an engineer working on a code-migration bot.

It does not. In a Claude Managed Agents (beta) multiagent session, a coordinator delegates to subagents, each with a context-isolated event stream called a thread. When a tool uses the `auto` permission policy, nothing inside a subagent's thread is treated as the client's intent. The client posts no messages in that thread, and whatever the coordinator writes to the subagent is excluded as well.

If the engineer wants the deletion recognized as his own intent, he has to say it himself on the primary thread, either in the text of a `user.message` event or in the description of a `user.define_outcome` event.